**My avatar photo came back from Nano Banana 2 looking slick and fake, even though I asked for "photo-realistic, 8K". Shouldn't those words make it look more real?**

No. The QuickDesign skill (anthropics/claude-plugins-community) says phrases like "photo-realistic", "studio quality" and "8K" trigger regeneration in Nano Banana 2 and should be stripped. It gives the same warning about compose-style openings such as "Compose a vertical 9:16 UGC selfie frame using two reference images...". The model then renders a fresh AI-looking image inspired by `@Image1`, the first reference, and the original's lighting, grain and lo-fi authenticity are lost. For UGC (user-generated-content style) work, the skill defaults to edit-style prompts: `Edit @Image1: add ...` or `Take @Image1 as-is and only change ...`. It also says not to re-list scene details the reference already shows.